Curious about a company-wide admin console, Dana plans to click through its setup "just to look around." She is the Primary Owner of her company's Claude Enterprise organization and an Admin of its Console organization, and those are the only two organizations the company has.

Dana should hold off. Enrollment in Claude centralized management, a beta on Enterprise plans, can't be undone and can complete as soon as someone starts setup. It is started at admin.claude.com by an eligible admin of any child organization, meaning an individual Claude organization under the company's parent organization. Eligible admins are the Primary Owner of a Claude Enterprise or Team organization and the Admins of a Console organization. When that person administers every organization under the parent, enrollment is immediate. Dana administers both, so no one else's approval would stand between her and a permanent change.